**Q: Before my team adds JupiterOne to Claude, I want to check something. My understanding is that the connector acts under my own JupiterOne permissions. Have I got that right?**

Yes. The JupiterOne listing in the Claude marketplace states: "Every action runs with your existing JupiterOne user permissions." The statement says "every action," so it covers reading and writing alike. It applies when the connector runs a J1QL query against your asset inventory or retrieves active alerts, and it applies equally when the connector creates a detection rule or builds a dashboard. In each case, according to the listing, the permissions in effect are the ones that you already have as a JupiterOne user.